# Design note: shared skill directories in an Agent SDK service

**Context.** Our service runs sessions through the Agent SDK, with one component in TypeScript and one in Python. Both need skills (folders containing a `SKILL.md` file) that live outside the project, in `../platform` and `../cli`.

**Decision.** Each component adds the two directories through its SDK option:

| SDK language | Option |
| :- | :- |
| TypeScript | `additionalDirectories` |
| Python | `add_dirs` |

**Rationale.** The SDK hands these directories to Claude Code as `--add-dir`, so they behave exactly like directories a developer adds with that flag. No SDK-specific loading rule has to be learned.

**What we receive.** An added directory contributes its `.claude/skills/`, its `.claude/commands/` and its `.claude/agents/`. Reviewers of the shared directories should remember that commands and agents placed there reach our sessions along with the skills.

**Preconditions.** The loads depend on the `project` setting source. It is on by default, and our configuration must leave it on. A `strictPluginOnlyCustomization` policy, bare mode or `--safe-mode` would each restrict the loads further, so adopting any of them means revisiting this design.

**Name clashes.** Both shared directories contain a `verify` skill, and our project has none. Claude Code gives the plain `/verify` to the directory added first, in `--add-dir` or `/add-dir` order. The other directory's skill runs under a prefixed name of the form `/<prefix>:<skill-name>`, which needs Claude Code v2.1.309 or later. We want the platform version as the default, so `../platform` must be the directory that is added first.